The practice profile of Anthropic's privacy-legal plugin (claude-for-legal) is a plain text file at `~/.claude/plugins/config/claude-for-legal/privacy-legal/CLAUDE.md`, and users can read and edit it directly. It can also be changed by command: `--redo` runs a full re-interview, `--redo <section>` re-interviews one part, and `--check-integrations` re-checks what is connected. Saying "update my playbook to prefer X" or "change my escalation threshold to Y" has the relevant skill write the change.

```
/privacy-legal:cold-start-interview --redo
/privacy-legal:cold-start-interview --redo <section>
/privacy-legal:cold-start-interview --check-integrations
```